**Is the Ingress manifest all the networking I need?**

*I figured applying a `gce-internal` Ingress in front of Claude apps gateway on GKE would handle the networking by itself. Am I missing something?*

Yes, there are two things to create yourself. An internal GKE Ingress needs a proxy-only subnet in the deployment's region, on the same VPC as the cluster. It also needs a firewall rule that allows traffic from that subnet to port `8080` on the gateway pods, which is the port the example `gateway.yaml` config listens on. Google's internal Ingress guide describes how to create both: https://cloud.google.com/kubernetes-engine/docs/how-to/internal-load-balance-ingress

That subnet appears in the gateway config as well. For a `gce-internal` Ingress, add its CIDR and the Ingress's IP address to `listen.trusted_proxies`. All of this belongs to the Google Cloud example for Claude apps gateway, which isn't a supported production deployment.